The backend of a ferry booking service is written in Java, but its developer wants to click through a Claude support chat this afternoon, before touching that codebase. She also wonders how much of a quick prototype she would have to throw away later.

Anthropic's customer support agent example splits the work in two. A `ChatBot` class wraps the Anthropic SDK and calls the model, `claude-opus-5-6`. The chat window is a Streamlit app whose `main()` function lives in `app.py`:

```python
import streamlit as st
from chatbot import ChatBot


def main():
    st.title("Ferry support chat")
    if "messages" not in st.session_state:
        st.session_state.messages = []
    chatbot = ChatBot(st.session_state)
    if user_msg := st.chat_input("Type your message here..."):
        st.markdown(chatbot.process_user_input(user_msg))


if __name__ == "__main__":
    main()
```

She starts it from a terminal:

```bash
streamlit run app.py
```

Streamlit is a Python framework, so the interface part exists in Python only. The `ChatBot` class is the piece that she can port to any language.